"Claude RAG agents with LangChain v1" is a Claude Cookbook tutorial by James Briggs, published on March 14, 2024. It builds a RAG (retrieval-augmented generation) agent in Python, meaning an agent that pulls in stored knowledge when it answers. The agent framework is LangChain v1, and three services divide the remaining work: Claude serves as the LLM, Voyage AI produces the knowledge embeddings, and Pinecone powers knowledge retrieval.